**The Scribe skill's three-product guardrail**

The Scribe skill, part of the partner-built Zoom plugin for Claude in anthropics/knowledge-work-plugins, sets a guardrail that it says to keep clear when related Zoom products overlap in how they are positioned. The guardrail assigns one role to each of three products:

- `scribe` = file/storage transcription service
- `rtms` = live media stream ingestion
- Meeting SDK Linux = participant bot capture / raw recording

Under this split, Scribe transcribes files and stored media, RTMS ingests live streams, and Meeting SDK Linux handles a bot that joins as a participant or records raw media.